`matchDeniedModels()` and `machinePolicy.didNotLoad` both arrived as alpha features in version 0.3.323 of the Claude Agent SDK for TypeScript, for hosts, the applications that run sessions through the SDK. `matchDeniedModels()` tells a host which models a `deniedModels` list blocks, by Claude Code's own entry rules. `machinePolicy.didNotLoad` is part of the result of `resolveSettings()` and tells a host when a machine policy source may be there and did not load.